Dmitri, a platform engineer, sees a spike of refused shell calls in Claude Code telemetry. Each record says `Bash` and `"reject"`, so he messages developers to ask what Claude tried to run.

He can get the command from the event. With this variable set, the `claude_code.tool_decision` OpenTelemetry event includes `tool_parameters`:

```bash
export OTEL_LOG_TOOL_DETAILS=1
```

The attribute is a JSON string of tool-specific parameters, and it is the place to look for the rejected command when `decision` is `"reject"`. It has the same shape as on the tool result event, minus post-execution fields such as `git_commit_id`.

If Dmitri later compares the two events for an accepted call, the values may not match. A permission decision can rewrite the tool input via `updatedInput`, and then `tool_parameters` on `tool_decision` may differ from the values on `tool_result`.